**I'm new to running Claude for our department. If we turn on enterprise-managed authorization, I assume each employee still has to go find and set up the connector themselves, right?**

No. With Claude's enterprise-managed authorization, announced in beta on June 18, 2026, the admin authorizes a connector a single time. After that, access flows through the groups and roles already defined in your identity provider (IdP), starting with Okta. People in those groups find the connector already in place the first time they open Claude. The feature is in beta on Team and Enterprise plans, and access is by application.